**Which organization has to be approved for an invite-only beta when I call Claude through Google Cloud?**

The one that setup created. Setting up Claude Models on Google Cloud (Anthropic managed) creates a new Anthropic organization for your Google Cloud project, separate from any Anthropic organization your company already has, including a Claude Enterprise organization.

Some beta features are open only to selected organizations. To use one of those, this new organization needs its own access, and access held by a different Anthropic organization doesn't satisfy that requirement. Confirm access for the setup-created organization before you build on a restricted beta.